**I remember Claude Opus 4 and Sonnet 4 being offered on Bedrock just like Opus 4.1. Are all three interchangeable for a tool-calling service?**

Their tool overhead matches, but their availability doesn't. Claude Opus 4 and Claude Sonnet 4 are retired except on Claude Models on Google Cloud (Google managed). Claude Opus 4.1 is retired too, with two exceptions: that same Google Cloud offering and Bedrock. Of the three, only Claude Opus 4.1 has Bedrock as an exception.

The system prompt that is added automatically to enable tool use has the same size on all three models, given at least one tool in the request: 313 tokens with `tool_choice` set to `auto` or `none`, and 315 tokens with `any` or `tool`.